A published, Verified listing is a requirement for offering signing in with Claude, a beta option, on an MCP connector. Anthropic decides which listings are Verified. The connector behind the listing must be remote and have one server address, and its **Authentication requirement** must be set to **Always required**. It also must not show a form in Claude before it connects; a region picker is an example of such a form.